With a demo due in the afternoon, a developer at an event-staffing agency is tempted to deploy anyway. Cosign keeps printing `no signatures found` for the Claude Enterprise MCP tunnel image that would connect Claude to the shift roster. She has already confirmed cosign version 3 or later, the public address on `us-docker.pkg.dev`, and a digest that matches the MCP tunnel releases list.

A chart or image that fails release verification must not be installed or run. Once those three checks are done and `no signatures found` remains, she contacts the agency's Anthropic account team.

The same holds for any cosign error other than `no signatures found` or `tuf refresh failed`. For `tuf refresh failed`, she could fix it herself by allowing `tuf-repo-cdn.sigstore.dev` or verifying from another machine.